**Building a throttle for Claude API fast mode calls. Which signals should it read?**

Two sets of response headers matter for requests sent with `speed: "fast"`. The `anthropic-fast-*` response headers let your throttle track usage against the fast mode rate limits. When a request does exceed a fast mode rate limit, the Claude API returns a 429 error with a `retry-after` header, which gives the number of seconds to wait before retrying. To look at the limits themselves, open the Rate limits page of the Claude Console at `platform.claude.com/spending/rate-limits`. Fast mode rate limits are separate from the standard rate limits, so headroom on standard-speed traffic tells you nothing about them. Fast mode isn't available on Claude Platform on AWS.